On rare occasions, Claude Sonnet 5.6 produces output that fails to match the schema given for structured outputs or strict tool use. Amazon Bedrock reports this as an error. Otherwise the response can carry a stop reason that the Sonnet and Haiku models you migrate from don't return, so existing code needs a new branch. That branch should throw the response away and retry a limited number of times. The value to check for is `schema_enforcement_failed`.